A manufacturer's analytics team uses Claude on Microsoft Foundry to summarize weekly reports. The reports include charts saved as PNG files, and an intern currently types the chart values into a text file so the summary can mention them.

That manual step can be replaced by sending the charts themselves. Microsoft Foundry offers vision, Claude's ability to interpret images, through the Messages API, and every Claude model there supports it. Vision is always on in the Messages API, so the team's current model needs no extra setup.

Each chart goes into the user message as an `image` content block, preferably before the text asking for a summary. PNG is a supported format, along with JPEG, GIF and WebP. Axis labels should be legible and not too small, and someone should verify the values Claude reads before the summary is circulated.